**Worked Example: A Landing Page Job Moving Through Gradial**

This walkthrough follows one job through Gradial, the enterprise marketing execution platform described in Anthropic's case study on Claude Opus 4.7. The job is to build a landing page from a Figma file.

**Before the job.** During customer onboarding, Claude processes the customer's brand guidelines, design system documentation and component libraries. It extracts the structured rules that power later execution. Each customer's brand and workflow context is stored in Gradial's knowledge graph.

**Step 1: Assignment.** A marketer assigns the landing page task. A content update from a Jira ticket, or a request for page variants for experimentation, would enter the same way.

**Step 2: Decomposition.** The orchestration engine breaks the job into subtasks and routes each to the best model. The engine is one part of Gradial's execution harness, alongside the knowledge graph, integration connectors and skills for enterprise marketing systems, and governance layers.

**Step 3: Authoring.** Subtasks that require detailed instruction-following often go to Claude. A typical one is authoring content into specific CMS components while respecting governance constraints and design system specifications. Suppose the page needs a content card inside a specific sub-container rather than a generic parent element. On nesting tasks of this kind, CEO Doug Tallmadge said Opus, for which he gave no version number, "often demonstrates better understanding of existing page structure." Placement mattered in Gradial's evaluations because the leading models had all reached near-perfect content accuracy.

**Step 4: Validation.** Claude helps perform brand compliance checks, accessibility validation against WCAG 2.2, and content QA against rules the customer has defined. Every output gets validated before it goes live.